When a new hire's start date is approaching, someone has to list the accounts, equipment and buddy to arrange beforehand, schedule Day 1 and Week 1, and set goals for the first 30, 60 and 90 days. Anthropic's HR plugin, kept under the name `human-resources` in the GitHub repository anthropics/knowledge-work-plugins, covers this work with one skill. That skill produces the checklist and first-week plan, and it is called `onboarding`.